Seeing no recorded usage just after a first API call to Claude Platform on AWS can simply be a matter of timing. A delay of a few minutes may pass between the call and the display of its usage data. Wait that long and then look again at the place where the numbers show up, the Claude Console's Usage page.